**Q1 is always January to March, so the earnings-analysis skill doesn't need to bother with fiscal calendars, does it?**

It does, because that mapping holds for calendar-year companies and fiscal years vary. The workflow of the earnings-analysis skill, in Anthropic's anthropics/financial-services repository, tells Claude to work out the company's fiscal calendar after identifying the latest quarter from search, so that the quarter is interpreted correctly. A calendar-year company has Q1=Jan-Mar, Q2=Apr-Jun, Q3=Jul-Sep and Q4=Oct-Dec, while the workflow lists other patterns for Nike, Apple and Walmart. It notes that many companies state their fiscal year in the earnings release header. If needed, Claude can search for `[company] fiscal year calendar`.